An inventory agent that Lucía built on the Claude API fetches a large supplier catalog on turn two. Forty turns later the catalog is still in the context, although nobody has asked about it since.

That happens because tool results become part of the conversation history and count against the context budget on every subsequent turn. Tool-result clearing (`clear_tool_uses_20250919`, beta header `context-management-2025-06-27`) recovers the space by swapping old `tool_result` blocks for short placeholders while keeping the record of the call. It is one of the safest, lightest-touch ways to free context when the content is re-fetchable, such as file contents that the agent can re-read or API responses that it can re-request. Lucía's catalog qualifies, since the supplier endpoint can be queried again. If the agent needs the cleared data later, it simply calls the tool again.